Building the top-performing agent in the room was the goal of one competitive session listed for Code w/ Claude 2026 Tokyo. Entrants would all work on the same shared game harness, send in runs of the agents they had built, and follow the results on a big-screen leaderboard that showed scores alongside a live game feed. The event's session page presented this head-to-head build-off as the agent battle.